**Turning a product off immediately for signed-in members**

Before Claude for Government release 2026.09.10.1, disabling Claude Code or Claude for Microsoft 365 reached signed-in members only after the product re-read its settings. Since that release the effect has been immediate, and anyone signing in to a disabled Claude for Microsoft 365 is informed on the sign-in page. An admin triggers this under Config > Product availability, with the switches labeled "Claude for Microsoft 365" and "Claude Code".